**Q: Our report-generation tool needs several minutes. If I turn on async tools, will the SDK tool runner let Claude carry on in the meantime?**

No. Async tools are a Messages API feature that lets Claude keep working while a slow tool runs, and the tool runner doesn't support them. The tool runner is the beta helper in the Claude SDKs that runs tools and manages the request/response cycle for you. When it drives the conversation, Claude waits for each tool's result, so your report tool holds up the next step until it returns.

To let Claude continue while the report builds, write the agentic loop yourself. In that design, your own code handles tool calls, tool results and conversation management in place of the runner.